The owner of a growing landscaping business hears from his company's paralegal that a screen of his new brand name turned up nothing. He takes this as a green light and starts pricing truck decals.

He is reading too much into the result. The screen was the `clearance` skill in the `ip-legal` plugin of Anthropic's anthropics/claude-for-legal repository, and the skill warns about exactly this reading. A "no obvious conflicts" result means only that the triage didn't find anything. It does not mean the mark is clear. The skill adds that clients have been sued over marks that passed a knockout search. Its disclaimer says a registered trademark attorney evaluates before anyone adopts, files, or invests in the mark, so the paralegal's next move is to send the memo to trademark counsel and ask the owner to hold the decal order.